A team lead at a university admissions office has received reports before that said only "improve the landing page," leaving her unable to tell why, how hard it would be, or when to do it.

The `performance-report` skill in Anthropic's Marketing plugin (knowledge-work-plugins repository) sets five parts for every recommendation:

- What to do.
- Why, linked to a specific insight from the data.
- Expected impact: high, medium or low.
- Effort to implement: high, medium or low.
- Priority: immediate, next sprint or next quarter.

Under this format, a landing page suggestion would come with the data insight behind it, an impact rating, an effort rating and one of the three timing labels, which are the details the team lead needs to assign and schedule the work.